**A `search_result` block followed by a text block: documentation Q&A in Go**

A `search_result` block carries retrieved text to the Claude API, and it can open a user message whose next block is the question. In this Anthropic Go SDK example for a documentation assistant, the search result holds a sentence from `https://docs.example.com/auth`, and the text block after it asks "How do I authenticate?".

```go
anthropic.NewUserMessage(
    anthropic.ContentBlockParamUnion{OfSearchResult: &anthropic.SearchResultBlockParam{
        Source:    "https://docs.example.com/auth",
        Title:     "Authentication",
        Content:   []anthropic.TextBlockParam{{Text: "Send the API key in the Authorization header."}},
        Citations: anthropic.CitationsConfigParam{Enabled: anthropic.Bool(true)},
    }},
    anthropic.NewTextBlock("How do I authenticate?"),
)
```